**Same eval, different conditions**

Scores from two rounds of tuning a Claude-powered app can be set side by side only if the cases ran the same way both times. Should the harness or serving platform begin reusing environments, batch differently or adopt new defaults partway through, that basis is gone. Assumptions are not enough here; if the eval needs one environment per case, the run artifacts should show that it got one. The preventive measure, held for the full hill-climbing loop, is pinning the runner and its dependencies.